**Whether an agent may fetch a URL from a user's message**

A URL that appears in the text of a user message may be fetched by an agent's `web_fetch` tool when the relevant setting is left unset, a state reported as null. For agents listed through the Anthropic Terraform provider's `anthropic_beta_agents` data source, the setting can be read but not written. It lives under `items.tools.agent_toolset_20260401.configs.web_fetch` as:

```
url_sources.user_input
```